A developer at a furniture retailer pastes the full text of an assembly manual into every customer question sent to Claude. She wants to store each manual once. The pull request template at her company has a line for the data-handling status of any new endpoint, and she needs the right words for it.

The Files API fits the storage goal: she uploads a manual, receives a unique `file_id`, and refers to that ID in a `document` block of later Messages API requests.

Her template line concerns the endpoint `/v1/files`, and it has two entries. For zero data retention (ZDR), the Files API's status is "Not eligible". For HIPAA, the status is also "Not eligible". Data sent to `/v1/files` is covered by neither. An uploaded manual is retained until it is explicitly deleted or reaches its configured expiration.